A field sales rep sends his administrator, Aiko, a screenshot from his phone. A Google Drive tool that she blocked for his custom role still looks switched on in the connector settings, and she worries that the block missed mobile devices.

The block is working. On Claude Enterprise plans, connector permissions for members with the "Custom" role are enforced in Claude Mobile on both iOS and Android. Blocked tools are stripped from Claude's view, and calls to them are rejected. The enforcement happens on Anthropic's servers, not in the settings screen.

What the rep sees is a display gap. A blocked tool may still look active in mobile connector settings until interface updates ship, but it can't be used. Aiko doesn't need to add any separate mobile restriction. For a more accurate picture, Claude on web and desktop shows the same tool grayed out.